**`client.beta.messages.batches.list`, `delete` and `results`** are beta message batch methods of the Anthropic TypeScript SDK, each with its own return type. `list` calls GET /v1/messages/batches and returns `BetaMessageBatchesPage`. `delete` calls DELETE /v1/messages/batches/{message_batch_id} and returns `BetaDeletedMessageBatch`. `results` calls GET /v1/messages/batches/{message_batch_id}/results and returns `BetaMessageBatchIndividualResponse`. Only `list` takes no batch ID.

```ts
client.beta.messages.batches.list({ ...params })
client.beta.messages.batches.delete(messageBatchID, { ...params })
client.beta.messages.batches.results(messageBatchID, { ...params })
```